**Comparison: solo agent use versus the shared workspace Notion is building**

Anthropic's case study on Notion contrasts two ways of working with AI agents. Notion, a collaborative AI workspace, is building the second on Claude Managed Agents, a suite of APIs for deploying cloud-hosted agents.

**One person, one agent.** Most agent interactions involve a single person with a single agent on a single machine. Colleagues cannot see what the agent produces, no approval workflow exists, and there is no way for others to step in and iterate together.

**A shared workspace.** Notion is building toward an arrangement where the same tools that structure human collaboration double as the way teams work with agents. Task boards, suggested edits and version history would serve people collaborating with agents just as they serve people collaborating with each other. Teams can already kick off 30+ concurrent agent tasks from a single task board, with results routed to the right people for review.

**Why Notion chose the shared model.** Customer behavior made the case. Before a native option existed, some customers built their own webhooks and custom servers to run Claude inside Notion. Eric Liu, Product Manager at Notion, said customers "were willing to jump through hoops to have a native experience of agents within Notion, and Claude was the one people wanted most."

**The goal behind it.** Liu stated Notion's ambition in one sentence: "We want to be the place where people and agents meet to do work."